Both the vector index and the keyword-based BM25 index of a retrieval-augmented generation (RAG) pipeline can hold more than a bare piece of a document. When Claude has written a snippet of context for a chunk, you merge that snippet with the chunk's original text and store the merged result in the two indexes. In contextual retrieval, as taught in the Claude Academy course "Claude with Amazon Bedrock", this merged text is called a "contextualized chunk".